**How to format files automatically with a Claude Code plugin hook**

A hook runs something automatically at a point in Claude Code's lifecycle. That something can be a shell command, an HTTP request, an MCP tool call, a prompt to a model, or a subagent. These steps add a shell-command hook, to a plugin that already loads, that formats each file after Claude writes or edits it.

1. Create `hooks/hooks.json` at the plugin root, which is where a plugin's hooks are saved:

```json
{
  "hooks": {
    "PostToolUse": [
      {
        "matcher": "Write|Edit",
        "hooks": [
          {
            "type": "command",
            "command": "\"${CLAUDE_PLUGIN_ROOT}/scripts/format.sh\""
          }
        ]
      }
    ]
  }
}
```

2. Add the script at `scripts/format.sh`. It pulls the edited file's path out of the hook's input with `jq`, then hands that path to Prettier:

```bash
#!/bin/bash
f=$(jq -r '.tool_input.file_path') && npx prettier --write --ignore-unknown "$f"
```

The hook locates the script through the `${CLAUDE_PLUGIN_ROOT}` path in its `command`. The folder name `scripts/` is merely a convention, so another name works as long as the path in the hook points to it.

3. Check the file before loading it. From the plugin directory, run this in your shell:

```bash
claude plugin validate .
```

4. Load the hook. In a session that is already running, enter `/reload-plugins`; otherwise start a new session. Claude Code picks up a newly added component after either action.